An agent that upgrades an open-source map-tile renderer runs install scripts from many third-party packages, plus scripts it writes itself. The maintainer worries that one of them could dig the GitHub token out of the machine and send it somewhere, and is sketching a wrapper to scrub environment variables.

That wrapper has nothing to scrub when the repository is mounted with a `github_repository` resource in Claude Managed Agents. The resource's `authorization_token` is never placed inside the session container. Code running there, including anything the agent writes, cannot read or exfiltrate it. Git operations still succeed, because an Anthropic-side git proxy adds the token after a request leaves the sandbox.

The token is also never echoed in API responses. The maintainer passes it in the `resources` entry when creating the session and cannot read it back from the API later.